**Does signing the Enterprise Frontier Safeguards terms have anything to do with the Compliance API? We haven't accepted them, and our Console org has a parent.**

It does. Accepting the Enterprise Frontier Safeguards (EFS) and Enterprise Data Controls terms turns on the Compliance API for your organization. Linked Claude Console organizations that have accepted them skip the standard setup steps.

Your situation is the other case: a Claude Console organization linked to a parent organization, without EFS. There is nothing for you to turn on in Claude Console. Ask whoever manages your parent organization to enable the Compliance API, or contact your account team. In a Claude Enterprise tenant, enablement at the parent level cascades to all linked organizations, including Console ones.